**Getting a file's content versus its metadata (Claude API beta)**

Fetching a file's content and fetching its metadata take different paths in the Claude API beta. The content comes from the path ending in `/content`, an endpoint called Download File, while the shorter path is Get File Metadata.

```
GET /v1/files/{file_id}/content
GET /v1/files/{file_id}
```

Adding a file means a POST to `/v1/files` (Upload File), seeing which files exist means a GET to `/v1/files` (List Files), and removing one means DELETE on `/v1/files/{file_id}` (Delete File).